**Q: So the ad-fatigue skill in the Supermetrics plugin finds worn-out ads and swaps in fresh creative for me, correct?**

Only the finding part is correct. The ad-fatigue skill in Supermetrics Ads & Marketing Analytics, a plugin in the Claude marketplace, is described as "Analysis only", so it identifies the ads without replacing them. It runs a creative fatigue check across Meta, TikTok, LinkedIn and other connected ad platforms. The pattern it looks for is rising frequency (how often the same people see an ad) combined with falling CTR (click-through rate). Ads that show this pattern are the ones it reports as needing a creative refresh.